**Project and project tag reports: a beta feature**

Project and project tag reports are Usage and Cost Analytics API requests that group or filter usage and cost by project or by project tag. The feature is in beta on Claude Platform, and its beta header is `analytics-usage-cost-2026-08-24`. Troubleshooting these reports begins with the client. When the calls go through an SDK or the `ant` CLI, confirm that the installed version is the latest one. Investigate a `400` error or a suspicious row only after that check.